# Troubleshooting `/eval-builder` results in Claude Code

These entries cover `/eval-builder`, the public beta Claude Code command (v2.1.346 or later, Claude subscription only) that tests `/code-review` on past pull requests and tests custom Claude Approvals classifiers. `REVIEW.md` is the file of review rules at the repository root.

**Scores are too unsteady to compare.**
Check the size of the test set, the saved list of past pull requests. Have Claude extend it to at least 20 pull requests that introduced a bug and as many healthy ones (those with no known bug) before you test any rule.

**Two runs differ and the cause is unclear.**
Something besides the rule may have changed. Comparable runs need the same model and the same test set, with Claude Code auto-updates disabled.

**You don't know how much movement is normal.**
Identical runs can score differently. Run the eval two times before editing `REVIEW.md` to see the size of that variation.

**A rule tested well, but `/code-review` isn't applying it.**
Confirm that `REVIEW.md` has been merged. `/code-review` follows the rule after the file lands on the default branch.

**Comments on GitHub pull requests changed after the merge.**
This can happen because the managed Code Review service reads that same `REVIEW.md`. It runs its own review, so its results can differ from the eval's scores, which describe the `/code-review` command.

**A classifier eval reports a wrong answer.**
Edit the classifier's files in your working tree, then repeat the eval, for example:

```text
/eval-builder classifier change_risk
```

Repeated attempts have a cost, since classifier evals count toward your usage just as code review evals do.